# `set your own sign-in in your shell or ~/.claude/settings.json`

When this phrase appears in a Claude Code message, it relates to the variables that Claude Code ignores in `env`. The wording names two places where you can set your own sign-in instead. One is your shell. The other is the settings file at `~/.claude/settings.json`. Setting the sign-in in either of those locations is what the message asks you to do.